**Q: `claude plugin validate` says `needs a fast GPU` for my mod's shader. That's only informational and I can ignore it, right?**

Don't ignore it. That message means the shader, the code that computes each pixel's color for your Claude Code mod's backdrop, is too heavy for the GPU. A heavy shader is one of the reasons a backdrop in the Desktop app's Code tab shows only its still `Svg`.

Simplify the shader and validate again until the output says `runs on any GPU`. You don't have to guess where to cut, because the output ranks lines by cost. Begin with the ones it ranks as costing the most. For a shader at `hooks/glow.ts`, the passing line reads `shader hooks/glow.ts: runs on any GPU`.